A policy researcher asked an agent for a two-page summary and has been opening the output file each time to guess whether the goal was met. She would rather read a recorded verdict and the reason for it.

A Managed Agents session keeps such verdicts in its `outcome_evaluations` array, which the Claude API's beta Get Session endpoint (`GET /v1/sessions/{session_id}`) returns. Entries have `type: "outcome_evaluation"` along with `outcome_id` (such as `outc_...`), `description`, `result`, `explanation`, `iteration` and `completed_at`. The example response holds this entry:

```json
{
  "completed_at": "2026-03-15T10:02:31Z",
  "description": "Produce a 2-page summary as summary.md",
  "explanation": "All five sections present with inline citations.",
  "iteration": 0,
  "outcome_id": "outc_011CZkZRSw2kEfs6ncTVmjxP",
  "result": "satisfied",
  "type": "outcome_evaluation"
}
```

She reads `result` for the verdict, `"satisfied"` in this case, and `explanation` for the reasoning behind it.